Whether any preparation is needed before calling the Spend Limits API depends on how the Claude Enterprise plan is billed. Usage-based plans can skip the step described here. Seat-based plans must first visit https://claude.ai/admin-settings/usage, part of claude.ai Organization settings, and activate usage credits. The switch may read "Enable extra usage" or "Turn on usage credits". An admin who is unable to flip it should ask an organization owner, the primary owner or the Anthropic account team.